The word "quantum" can refer to physics, to computing, or simply to something very small. Claude, when handling a request through Google Cloud's Vertex AI, starts by representing each token as a long list of numbers that covers every possible meaning of the word. That list is an embedding. Claude then modifies each list using the neighboring embeddings so that the fitting interpretation stands out, and this adjustment is called contextualization.